**Faster decoding of streamed events in the Java SDK**

Decoding of streamed events and of unions with many variants was sped up in the Anthropic Java SDK client on 2026-12-03, and timestamp parsing no longer threw exceptions first. On the API side, that day's release brought a beta analytics list covering projects in the new projects experience, plus an error code named `organization_url_fetch_disabled`. Its version number was 3.17.0.